**Skipping the hand-written retry after a classifier refusal**

When a safety classifier refuses a request to a model such as Claude Fable 5.2, an application could catch the refusal and call a second model itself. The Claude API can do that work instead: it retries on another model and hands back a single response. The feature is server-side fallback, a beta enabled by sending `server-side-fallback-2026-07-01` and setting the `fallbacks` field. Keep your own retry for batch requests and for Microsoft Foundry, where the feature is unavailable.